The backlog of a fiber-internet installer's tooling team holds several tickets about Claude in Slack: allow it only in signed-off channels, review how it is configured, keep that configuration in Git, and stop wiring up each channel's tools by hand.

All of these fit the Claude Tag API, which manages Claude Tag (Claude as a Slack teammate) and is in beta for Claude Enterprise organizations only.

On the governance side, it lets the team turn Claude on only in approved channels and audit Claude Tag settings. On the automation side, it supports keeping configuration in version control, managing Claude Tag with Terraform, and having a script give a channel its tools.

A ticket to connect another Slack workspace would be handled differently, since that task stays in claude.ai.